Before a call such as `client.messages()` can appear in a Java program that uses the Claude API, the program has to know where the client classes come from. Searching the message model packages will not turn them up. The Claude API Java SDK gives clients their own pair of prefixes, `com.anthropic.client` and `com.anthropic.client.okhttp`, and under those prefixes sit `AnthropicClient` and `AnthropicOkHttpClient`.

```java
import com.anthropic.client.*;        // client prefix
import com.anthropic.client.okhttp.*; // okhttp client prefix
```